NumbersGame MCP, a Claude marketplace plugin for QuickBooks Online and Xero, names its record-creation tools with the prefix `create_`. Those shown in its listing include `create_account`, `create_bill`, `create_bill_payment`, `create_class`, `create_credit_memo`, `create_customer`, `create_department`, `create_deposit`, `create_employee`, `create_estimate`, `create_invoice`, `create_item`, `create_journal_entry`, `create_payment` and `create_purchase`. In each name, the part after the prefix identifies the kind of record being created.